An engineering manager has a dozen repositories on the older release and must decide whether upgrading them is urgent this sprint. The migration guide for Claude Code Action, Anthropic's GitHub action for pull requests and issues, makes three statements about version compatibility. Workflows written for v0.x will continue to work, but with deprecation warnings. Version 1.0 is the recommended version for all new workflows. Future versions may remove deprecated inputs entirely.

For her planning, the existing workflows keep running in the meantime, and any new workflow should start on `anthropics/claude-code-action@v1`. Deprecated inputs such as `mode`, `direct_prompt`, `claude_env` and `timeout_minutes` are the parts exposed to later removal. The guide says "may remove", which makes the removal a possibility, and it attaches no date to it.